Whether a non-solicit or non-compete clause holds up depends on the contract's governing law. California treats such clauses as unenforceable under Bus. & Prof. Code §16600, many EU jurisdictions restrict them, and other places enforce them with limitations, according to the saas-msa-review skill in Anthropic's claude-for-legal repository. The skill includes this entry in its jurisdiction delta check, a comparison of playbook positions with the SaaS agreement's actual governing law, and attaches the tag `[jurisdiction — verify]` to it.